**Is the workspace header only for the Messages API?**

*I already log `anthropic-workspace-id` on Messages calls. We're adding Claude Managed Agents now and I'd like to record which workspace each session lives in. Do I need a different mechanism?*

No, the technique you have carries over. The accessors that read `anthropic-workspace-id` on a Messages API response also read it on other Claude API endpoints, and the Claude Managed Agents APIs are among them. In the Python SDK, the header read on a raw response looks like this:

```python
workspace_id = response.headers.get("anthropic-workspace-id")
```

For sessions, take the header from the response to the request that creates the session. Store that `wrkspc_` ID alongside your session record, and you know which workspace the session belongs to.